# Configuration review: two `mcp_servers` entries in a Claude for M365 deployment

An IT team runs the Claude for M365 Office add-ins through an LLM gateway and lists two MCP (Model Context Protocol) servers as connectors in `mcp_servers`. Both misbehave, and a reviewer reads each entry.

**Entry 1: a ticketing server that expects each user to sign in with OAuth.** Users see the error that the server "refused the credentials it was sent (HTTP 401)".

*Review comment:* This message means that the add-in tried to connect with no user sign-in and the server replied `401`. Because users are supposed to sign in with OAuth, the entry needs this setting:

```json
"discover": true
```

The advice would differ if the add-in were meant to send a credential itself. For an entry that has `headers`, check that the header names and values are still valid on the server. For an entry with no `headers`, add the credential that the server expects in `headers`.

**Entry 2: a glossary server that needs no authentication.** Users see a "Connect" prompt for it anyway.

*Review comment:* The add-in is offering a sign-in that this server has no way to complete. Change the entry so that it contains:

```json
"discover": false
```

Allow for a delay when testing the second fix. An add-in that was already running when the setting changed can go on showing "Connect" until it reloads, so a lingering prompt doesn't prove that the change failed.

Both comments apply only to servers in `mcp_servers`. Servers that come from the Enterprise Admin Console are corrected through its "Headers" and "OAuth" fields.